A build engineer, Sunil, keeps an idle Claude Code process waiting and wants to point it at a freshly checked-out branch, with a model and title chosen per job. The idle process is a `SpareProcess`, the alpha handle that `prewarm()` returns in Claude's TypeScript Agent SDK v0.3.282 or later.

`claim({ prompt, options })` binds the spare to a session in `options.cwd`, which is required, and sends the first message. It returns a `Query` synchronously, as `query()` does, and can be called only once.

```typescript
const q = spare.claim({
  prompt: "Summarize the failing tests",
  options: { cwd: "/work/branch-42", model: "claude-opus-4-6", title: "CI triage" },
});
```

Besides `cwd`, `model` and `title`, the `ClaimOptions` can set `additionalDirectories`, `permissionMode`, `maxThinkingTokens`, a flag-settings overlay in `settings`, `appendSystemPrompt`, `agents`, and per-session tokens in `env`. Claude Code can refuse a claim, so Sunil also watches the spare's `claimed` promise.